**When an MCP server cannot verify or reach a webhook callback**

Six reason values describe a callback endpoint problem in SEP-3415, the Model Context Protocol Events extension proposal created 2026-10-05: `connection_refused`, `timeout`, `tls_error`, `http_4xx`, `http_5xx` and `challenge_failed`. They are the `lastError` categories, and one of them appears in `data.reason` when the endpoint a client supplied is unreachable or does not pass verification. Poll and push delivery never produce this error, because it is limited to webhook mode. Its code is `-32027` and its name is `CallbackEndpointError`.